`name`, `issuer_url`, and `jwks` are the arguments that register GitHub Actions as an OIDC provider for Workload Identity Federation in the Anthropic Python SDK. The client needs an `org:admin` access token. The URL for GitHub Actions is `https://token.actions.githubusercontent.com`, and signing keys are found through JWKS discovery. The issuer object that comes back exposes `id`, `name`, and `issuer_url`.

```python
client = anthropic.Anthropic()

issuer = client.organization.federation.issuers.create(
    name="github-actions",
    issuer_url="https://token.actions.githubusercontent.com",
    jwks={"type": "discovery"},
)

print(f"id: {issuer.id}")
```